`agent-memory-2026-07-22` is the beta header for memory store calls in Claude Managed Agents. A memory store is where an agent writes what it remembers as it works, and a dream (research preview) produces a cleaned-up store from an existing one. Although both features handle the same kind of resource, their headers are separate: dream endpoints take `dreaming-2026-04-21`, session calls take `managed-agents-2026-04-01`, and calls on the store itself take `agent-memory-2026-07-22`.